**Is there any real evidence that adding "call this when..." to a tool description helps, or is it prompt folklore?**

It has a measurable effect on recent Claude Opus models. These models reach for tools more conservatively, so they can pass over a tool in cases where calling it would be right. Putting trigger conditions in the tool's `description` gives a measurable lift in the should-call rate on them. In a Claude API tool definition, that means stating the situations that call for the tool in addition to its function, such as "Call this when the user asks about current prices or recent events".